The audit step finishes the job of restricting Claude Tag to approved Slack channels. Go through every channel and workspace, and clear `enabled` (`Enabled` in C# and Go) by setting it to `null` on each workspace and each unapproved channel that stores `true`. They then inherit the off default, as does any channel that Claude is invited to later. With the Claude Tag API (beta, Claude Enterprise only), the Python SDK clears a channel like this:

```python
client = anthropic.Anthropic()

channel = client.beta.organization.claude_tag.slack_channels.update(
    "slch_011CZkZmRt4vNq8sHbYw2KdX",
    settings={"enabled": None},
)
```